A test suite that passes on Claude Sonnet 4.6 says nothing about whether history-editing code will survive on Claude Sonnet 5.6. Sonnet 4.6 never verifies that the system prompt, tools and messages ahead of a replayed thinking block are intact, and neither do Sonnet 5, Sonnet 4.5, Sonnet 4 or Haiku 4.5. Results from Sonnet 5.5 or Haiku 5.5 are also inconclusive, since those two might allow the same request. Remove edits to earlier turns from Messages API code ahead of migrating, because Sonnet 5.6 runs this verification, known as the prefix check, and returns a 400 error by default.